Priya maintains a billing service. Her Claude Code cloud session also reads a shared library repository, and one morning the session starts without that library. Her team uses a self-hosted environment, which runs sessions on runners inside the company network (public beta on Team and Enterprise plans).

The runner's log shows `could not read context source`. That line means the git host kept answering HTTP `429`, or a wrapper installed as `git` kept exiting `75`. On a runner with no `checkout` hook, the runner can skip a repository the session only reads from, unless that repository is first among the session's repositories. Priya's library was listed second, so it was skipped.

To retry, she starts a new session. The runner also tries the repository again each time the existing session starts on a runner. Before Claude Code v2.1.311, the session start failed in this case.